**Questions about counting things in a Claude API application that uses thinking**

*How many round trips should I expect to see for one tool call?*
In Anthropic's example of a Messages API tool loop, a single tool call spans two requests and two responses. The example is titled "Reading the requests of a Messages API tool loop", and it follows each of those requests and responses one field at a time.

*Can I find out how many tokens Claude's reasoning takes?*
Yes. A developer who uses adaptive thinking on the Claude API can count the tokens spent on the reasoning. Anthropic's cookbook guide "Work with thinking blocks" covers this.

*Is the token count all I get, or can I look at the reasoning?*
You can read it too. Thinking blocks are where an application reads Claude's reasoning, and that reasoning can also be streamed. The same guide treats reading, streaming and counting together.

*How do I see what changes from one effort level to another?*
Hold the prompt fixed and vary only the effort level. Anthropic's example "Comparing effort levels" sends one prompt at every level, then sets the results side by side on two measures: tokens and time. A developer building, say, a code-explanation feature could pick one typical snippet as the prompt and fill in a row of tokens and time per level.

*Which of these fits my question?*
For the shape of a tool call's traffic, trace its two requests and two responses. For the content or size of the reasoning, work with the thinking blocks. For a choice among effort levels, run the single-prompt comparison.